**Asked for `limit=1000`, got far fewer. Done?**

Not necessarily; look at `next_page`. On the Claude Compliance API endpoint for local session transcripts, `GET /v1/compliance/apps/sessions/local/{session_id}/messages` (Claude Enterprise only), `limit` is a ceiling on the message count. It defaults to 100 and tops out at 1,000. The response also has a size limit, and a page that reaches it ends early even though more messages remain.

The loop that reads everything goes like this:

1. Request the first page without a `page` parameter.
2. If `next_page` holds a value, send that value as `page` on the next request.
3. Stop only when `next_page` is `null`.

Comparing the length of `data` with `limit` can end your walk before the conversation does.